**Troubleshooting: users cannot start a workflow on demand in an MCP-based app**

**Symptom.** Your team defined a standard routine for an app that uses Claude, for instance a guided writing session, and exposed it as a tool on a Model Context Protocol (MCP) server. Users want to launch it themselves, but the app gives them no direct way to do so.

**Cause.** The routine was built with a primitive that someone else controls. An MCP tool is a function under the model's control, so Claude decides when it is called. A workflow that people start at a moment of their choosing calls for a different primitive.

**Fix.** Expose the routine as an MCP prompt. A prompt is a predefined workflow, and it is user-controlled: the person decides when it is triggered. Prompts are the primitive to use when you want ready-made workflows that users can access easily.

Connect the prompt to a direct action in your interface. Typical triggers are:

- a button the user clicks
- a menu option the user selects
- a slash command the user types

**A reference point.** Claude's own interface shows the pattern. Workflow buttons sit below the chat input and let users quickly begin common tasks like writing, learning or coding. The workflow exists ahead of time, and the click from the user is what starts it.

**Check.** After the change, confirm that a user can find the button, menu option or slash command and that the routine begins when they use it.